`purview_sensitivity_labels` is a field of the Claude Compliance API's chat file metadata that reports the Microsoft Purview sensitivity labels a file had when it was uploaded:

```
purview_sensitivity_labels: Found or NotApplicable or Unreadable or NotChecked or null
```

The value is null when no answer is available. One cause is that Anthropic had not enabled the field for the organization at the time of upload. For a project file, the value is always null.